Three fixture rows went into the test, and one row came out of the live call. A developer at a dental software vendor had mocked the report of outside tools that colleagues hook up to Claude, writing a separate row for each spelling she had seen in team configs. Her test then failed against real data.

The fixture was wrong. Those tools are called connectors, and the connector usage endpoint of the Claude Enterprise Analytics API, which serves Claude Enterprise organizations, normalizes connector names across sources. `Atlassian MCP server`, `mcp-atlassian`, and `atlassian_MCP` all appear under the single name `atlassian`.

She should rewrite the fixture around the normalized name and assert on `atlassian`. Her code also needs no step that folds those three spellings together, because the API has already merged them before it responds.